An administrator revokes an organization's customer-managed encryption key, and afterward the Compliance API cannot decrypt some local session transcripts (from sessions run on users' machines). Each page of the messages endpoint that contains such content fails with a 503 until the key can be used again. A disabled, destroyed or unreachable key has the same effect. The body is one that is usually transient in other circumstances: "Captured content is temporarily unavailable. Try again shortly."